Marcus runs a four-person startup that builds on the Claude API. While organizing his vendor paperwork, he notices he has nothing on file about how Anthropic processes data, and he starts drafting a document of his own to send over.

He can stop drafting and look at what already exists. Anthropic has a Data Processing Addendum, usually shortened to DPA, which commercial customers can view and sign. The steps are explained in the Anthropic Privacy Center (privacy.claude.com), in an article called "How do I view and sign your Data Processing Addendum (DPA)?"

The article belongs to the Commercial Customers collection, which applies to the API, the Console, and the Team and Enterprise plans. As an API customer, Marcus is in that group. He opens the collection, picks the DPA article, and follows its directions for viewing and signing.